**Q: If I move my coding work to Claude Code cloud sessions, do I get a separate usage pool from my regular Claude chats?**

No. A cloud session, meaning a Claude Code session that runs on cloud infrastructure, shares its rate limits with everything else you do in Claude and Claude Code on the same account. A chat in the Claude app, a local Claude Code session in your terminal and a cloud session all draw on one allowance. You aren't billed separately for the cloud VM, but the work done in it counts toward your plan's usage limits. Cloud sessions are offered on Pro, Max, Ultra and Team plans, and to Enterprise users whose seat includes Claude Code.